# An AWS profile and a Windows server

Raj's team reaches Claude through Amazon Bedrock with a named AWS profile. When he points Claude Desktop on third-party (3P) at their Windows build server, the session fails as it starts.

For SSH remote sessions, which run Claude Code on an SSH host, Amazon Bedrock and Claude Platform on AWS both refuse AWS sign-in (IAM Identity Center) and named profiles on a Windows host. Those kinds work on a Linux or macOS host with a sign-in on the host. Before Claude Desktop 20.12914.0, the only host sign-in that works is an Amazon Bedrock named profile.

Raj switches to a bearer token, identity provider sign-in or credential helper; Claude Platform on AWS takes an API key or credential helper. Both providers also refuse a named profile with `inferenceBedrockAwsDir` not below the user's home directory, or with no `inferenceBedrockProfile` where the folder is `~/.aws`.